**`file_id = None` and the extraction loop**

`file_id = None` opens the Python pattern for locating a file that an Agent Skill generated. The variable stays `None` unless the loop over the Messages API response finds an output:

```python
file_id = None
for block in response.content:
    if block.type == "bash_code_execution_tool_result":
        if block.content.type == "bash_code_execution_result":
            for output in block.content.content:
                file_id = output.file_id
```

The block type is tested first and the type of its content second. These are the result types that current code execution tool versions return.